As a cost lever, prompt caching comes ahead of every other change to a Claude API workload, and once enabled it is left on permanently. It belongs to the free wins, the levers that lower spend without lowering output quality. In Anthropic's published measurements it was the largest single lever on every model and benchmark tested, cutting agent-loop cost several-fold at high hit rates. Those results are directional, and a workload made mostly of unique per-request payload has little that can be cached.